**True or false: five claims about EFS storage in Amazon S3**

Each claim concerns a customer-held bucket built by the Terraform setup for Enterprise Frontier Safeguards (EFS).

**"Anthropic's maintenance role can permanently erase data."** False. The `anthropic-maintenance` policy grants `s3:DeleteObject`, a soft delete, alongside get and put under `slab/`, `media/`, `slab-manifest/` and their `safeguards-data/` counterparts. It never removes an object version.

**"The customer's own users can hard-delete slab versions."** False while `NobodyHardDeletesSlabVersions` stands. That statement denies `s3:DeleteObjectVersion` to principal `*` on `slab/*` and `safeguards-data/slab/*`, so it has to be removed before the bucket can be emptied. Lifecycle rules still remove those versions, and `media/` is not covered.

**"Adding one more expiry rule is harmless."** False. The file defines eleven lifecycle rules, to be kept as written. A bucket with an added expiry rule, or without a required rule, fails "Test setup" (the Claude Console's check) or a later check. Two rules are bucket-wide: `anthropic-abort-incomplete-multipart`, which aborts uploads 7 days after initiation, and `anthropic-expire-delete-markers`.

**"A review summary can expire well before a review case."** True. `anthropic-efs-review-expiry` matches the prefix `review-` and uses `review_expiry_days` for current and noncurrent versions alike. `anthropic-efs-review-summaries-expiry` also matches `review-summaries/` with `transcripts_expiry_days` and 3 noncurrent days, the same values that `anthropic-efs-transcripts-expiry` applies to `transcripts/`. The shorter limit decides for a summary.

**"A request without TLS succeeds if IAM allows it."** False. `RequireTls` denies `s3:*` whenever `aws:SecureTransport` is `false`. The bucket also turns on all four public access block settings, uses `BucketOwnerEnforced` ownership, has versioning `Enabled`, and encrypts by default with `aws:kms`, the key the file creates, and `bucket_key_enabled = true`.